Aisha, a backend developer at a travel agency, added a home-made safeguard to the proxy that Claude calls: it remembers every token ID it has seen and refuses repeats. Now the first request in a conversation works and the next one is turned away.

That safeguard conflicts with how Claude Tag authenticates to a gateway, the service you run between Claude and your internal systems. Every request carries a JSON Web Token (JWT) in the `Authorization: Bearer` header, but not a fresh one each time. Claude reuses a token for a session's requests for about five minutes, or until the gateway answers 401 to it. A repeated `jti` claim is therefore normal and must not be handled as a replay, so Aisha should remove the rule. She also shouldn't assume one token per session, because a busy session can use many tokens simultaneously.